**Q: Before we turn on tool search for our Claude API agent: the tools have bare names like `send_message` and `list_prs`. Worth renaming?**

Yes, if they span several services or resources. Prefix each name with the service it belongs to, turning those two into `slack_send_message` and `github_list_prs`. This practice is called namespacing, and it keeps tool selection unambiguous as the library grows. It is especially important when you use tool search.

A name like `send_message` doesn't say which system it reaches, while the prefixed form does. Renamed tools still have to match `^[a-zA-Z0-9_-]{1,128}$`, so use an underscore or hyphen as the separator rather than a dot or a space.